Hiding a model's thinking from the stream is not the same as skipping it. On the Claude API, a request can stream no readable thinking while the model carries out all of that thinking anyway, and the possible gain is an earlier start for the final text after it. A developer who wants this behavior chooses the nothing-readable option of the `display` field on the thinking configuration, then checks time to first text to see whether it moved.